**Claude built my weekly news agent, but honestly I have no idea what it does step by step. Can I see inside it?**

Ask Claude to draw the workflow. As the last step of its agent exercise, the Claude Academy course AI Fluency for Scientists (beta) has you send this request in the same chat where the agent was built:

```
Now make a diagram to help me understand the workflow that the agent will follow, broken down into granular steps, with an input and an output at every step.
```

Because every step names its input and its output, you can follow what goes in and what comes out at each stage of the agent's run.